Several-fold reductions in agent-loop spending appeared in Anthropic's published runs when a high share of input was served from cache. No other cost lever matched that effect on any Claude model or benchmark that was measured. A 40-turn task sends its first turn 40 times, and lowering the price of that repeated content costs nothing in output quality. The Claude API feature responsible is prompt caching. The measured gain depends on the hit rate being high, and it indicates direction and rough size, not a promised figure.